**Q: What building blocks do I get in the Agent SDK workshop breakouts? List, please.**

The breakouts in Anthropic's Agent SDK workshop give you a library of pre-built components in two groups of six.

The tool categories are `schedule`, `knowledge`, `support`, `ops`, `code` and `memory`.

The sub-agents are `researcher`, `summarizer`, `classifier`, `verifier`, `writer` and `procedure_runner`.

You build your agent by deciding which of these to combine, and you record those picks, along with the system prompt, in your breakout's `config.py`. No code writing is involved. The `freeform/` breakout offers a blank canvas with the full library for people who have their own use case.